The documents server of the Claude for Healthcare contracts skill makes no outbound network connections itself. For text extraction it shells out to `lit` (liteparse) and `pdftotext`, both local. One exception applies: liteparse's OCR path fetches a tesseract language file of about 15 MB, `eng.traineddata`, from a CDN the first time it runs and then caches it. An airgapped host must have that file pre-staged. Extraction with `--no-ocr` is network-free.